Mei's Keycloak server uses a certificate issued by her company's internal certificate authority (CA), and the Claude apps gateway will not trust it. She tried entering the path of the CA file in the configuration, which did not help.

The right field is `ca_cert_pem` in the `oidc` block of `gateway.yaml`, meant for Keycloak or Dex behind corporate PKI. It holds the PEM-encoded CA certificate itself, not a path. To use a mounted file, Mei writes a file reference, which the gateway resolves to the file's contents at boot:

```yaml
oidc:
  ca_cert_pem: ${file:/etc/gateway/idp-ca.pem}
```

This certificate replaces all other trusted CAs instead of adding to them. The replacement applies only to the gateway's requests to the identity provider.